An IT support technician at a design studio has two tickets, one from a Mac user and one from a Windows user. Both say Claude Desktop doesn't list the Filesystem Server, the local Model Context Protocol (MCP) server that gives Claude access to files. She wants to see whether the server itself complains when it starts.

Running it by hand in a command line, outside Claude Desktop, shows any errors directly. On macOS or Linux the command is:

```bash
npx -y @modelcontextprotocol/server-filesystem@2.4.1 /Users/username/Desktop /Users/username/Downloads
```

The Windows equivalent is:

```powershell
npx -y @modelcontextprotocol/server-filesystem@2.4.1 C:\Users\username\Desktop C:\Users\username\Downloads
```

In each case she replaces `username` the same way it was replaced in that machine's `claude_desktop_config.json`, the file where Claude Desktop's servers are configured. She then reads whatever errors the terminal prints.